**Q: The ledger in the openshell-policy quickstart is just an audit log, so I can trim or rotate it without changing behavior. Correct?**

Not as the quickstart is built. The ledger also serves as control state: stops, breaker counts and the record of which sandboxes agentpolicy made are all read from it. Losing part of the ledger therefore lifts stops and replaces sandboxes. The `ARCHITECTURE.md` of this claude-quickstarts reference, which holds Claude Managed Agents sessions in NVIDIA OpenShell sandboxes to a signed ceiling, lists this as an open point. It says the control state belongs in a small store of its own, one that refuses when it goes missing. Moving the state there would also let the ledger be rotated.